**Git status check in Claude Code auto mode**

Claude Code's auto mode classifier, the component that reviews each tool call in place of a permission prompt, sees the repository's current git status before a command that could discard uncommitted work. Anthropic's example of such a command is:

```
git reset --hard
```

Having the status lets auto mode know what is being reset. Anthropic listed this check in August 2026 as one of its recent safety features for auto mode.